Giving agents access to a codebase, credentials, or internal systems raises the question of who will notice misuse, since reading all their session histories is a large job. A self-hosted Claude Managed Agents server can have Claude Haiku 5.5 do the reviewing and surface the misuse. The results are imperfect: risky behavior can go unnoticed, a session can be flagged in error, and very large sessions aren't checked. The feature that provides this is risk detection.